Nadia researches conference venues across dozens of websites, and Claude stops to ask her permission at each new one. She wants to know what controls those questions.

With Claude in Chrome, Anthropic's browser extension, in Claude Desktop on third-party (3P), the mode decides. Outside **Auto mode** and bypass permissions mode, Claude asks the user to approve every site. In Claude Desktop 19.28495.1 or later, a task in **Auto mode** uses most sites without that question, the same way a Code session does. Running her task in **Auto mode** on such a version removes most of the interruptions.

Two limits hold in every mode. Claude asks before each action on a site that Anthropic rates as high-risk, and it can't use a site that her admin has blocked.